**When Claude's fast mode is rate limited I'd rather take a slower answer than sit waiting. How do I do that?**

Catch the rate limit error and send the request again with `speed: "fast"` removed, which runs it at standard speed. Give the first, fast attempt a `max_retries` of `0`, so that the SDK skips its automatic retries and fails at once. In Python on the Claude API:

```python
client = anthropic.Anthropic()
params = {
    "model": "claude-opus-5-5",
    "max_tokens": 1024,
    "messages": [{"role": "user", "content": "Hello"}],
}

try:
    message = client.with_options(max_retries=0).messages.create(speed="fast", **params)
except anthropic.RateLimitError:
    message = client.messages.create(**params)
```

A retry count of `0` also stops retries for overloaded and internal server errors, which this short version leaves unhandled. Microsoft Foundry differs: there you retry on a deployment of the standard model.